**Who reviews flagged cases?** is a Claude Console setting that may appear for Claude Platform workspaces on Anthropic-managed storage. It controls Anthropic Human Review, under which a small, specialized Anthropic team can review automated safety monitoring findings. Selecting **Anthropic** turns the review on, and selecting **My organization** turns it off. Either change takes up to 2 hours to apply. Workspaces on Enterprise Frontier Safeguards (EFS, in beta) always have Anthropic Human Review off.